A marketplace uses `claude-opus-5-6` to label listings A, B or C, and its code verifies each label. Whenever the verification fails, it blindly repeats the identical call, which doesn't always help.

The Claude Messages API reports why a response ended in `stop_reason`, and that value should decide the next step:

- **`max_tokens`:** The response may contain no `text` block at all. Thinking tokens count toward the limit, so the code increases `max_tokens` and resends.
- **`refusal`:** Claude declined to respond. The request can be retried on a different model.
- **Anything else:** The code either sends the request again or reports the failure.

With this branching, a listing whose response was cut off gets a larger limit, a declined one can go to another model, and the rest are repeated or logged for the team.